An engineer building a shipment-tracking agent asks her coding assistant to create it. The assistant runs the sync command in its shell, a plan scrolls past, the command exits, and no agent exists afterwards.

Nothing is broken. `ant apply` is the `ant` CLI command that creates Claude Managed Agents resources (hosted agents and their sandbox environments) from files, and it normally asks before it creates anything. A coding agent's shell has no terminal, so there the command prints the plan and exits. It applies the changes only when `--yes` is passed.

That flag stands for the engineer's approval. The assistant shows her the preview first and adds `--yes` only after she says to go ahead:

```sh
ant apply --dry-run -v agents/shipments.md environments/shipments.yaml
ant apply --yes agents/shipments.md environments/shipments.yaml
```